**Q: I support both our account executives and our product managers. What comes in Anthropic's prebuilt Claude Cowork bundles for those two groups?**

Those bundles are plugins, which pair connectors (links to outside tools) with skills (repeatable task instructions). Anthropic's Sales plugin connects HubSpot, Close, Clay, ZoomInfo and Fireflies, plus Slack. Its skills cover account research, call prep, pipeline reviews and competitive battle cards.

Anthropic's Product plugin connects Atlassian (Jira and Confluence), Linear, Notion and Slack. Its skills cover feedback clustering, PRD writing, sprint updates and competitive teardowns.

Slack appears in both, and each has a skill for competitive work: battle cards for sales and teardowns for product.